**Q: Repo URL and version for the SwiftPM entry, please. I'm pulling Claude into a Foundation Models project.**

This goes in `Package.swift` to fetch Claude for Foundation Models, Anthropic's beta Swift package for Apple's Foundation Models framework:

```swift
dependencies: [
  .package(url: "https://github.com/anthropics/ClaudeForFoundationModels.git", from: "0.1.0")
]
```

If you would sooner manage it from Xcode, open the **File** menu, choose **Add Package Dependencies…**, and paste the same repository URL. Both routes need Xcode 27 (beta). Whichever you take, finish by listing `ClaudeForFoundationModels` among your target's dependencies so that your source files can import it.